**Q: Where do I find Zoom's own docs and some working code for the Windows Video SDK?**

Two external resources are named by the video-sdk/windows skill, which belongs to the partner-built Zoom plugin in Anthropic's knowledge-work-plugins repository. For Zoom's official documentation of the Zoom Video SDK for Windows, it links https://developers.zoom.us/docs/video-sdk/windows/. For sample code, it links the GitHub repository zoom/videosdk-windows-rawdata-sample, at https://github.com/zoom/videosdk-windows-rawdata-sample. The skill also has reference files of its own: `SKILL.md` is its complete Windows development guide, and `references/windows-reference.md` is its API reference.